`docker system df -v` shows the size of each volume on a Docker host, which makes it useful for self-hosted Claude Managed Agents on Docker Compose.

```bash
docker system df -v
```

Session volumes there share the database's disk and have no size limit. They can fill that disk and stop the database, so watch the disk and free space when it runs low.